A school secretary tests a new staff assistant that the district's developer built with Claude on Google Cloud's Vertex AI. She asks it to nudge her about a field trip form next Monday. It identifies the right Monday, but the day arrives and no notification appears, so she goes back to sticky notes.

Working out the date was only part of the job. As the Claude Academy course "Claude with Google Cloud's Vertex AI" explains, Claude has no built-in mechanism for setting a reminder. Even with a correct date in hand, it cannot create the reminder itself. The developer needs to give Claude a custom tool, an ability that the developer builds and Claude can call. The course's reminder project includes a "set a reminder" tool for this purpose, which supplies the missing mechanism for setting up future notifications.